**Five failed uploads in a row. Who do I tell, and what do they need?**

*My job keeps getting 5xx responses from the Plugins API on Claude Platform. Each time it confirms nothing was stored and fires again immediately. Is there an official maximum?*

The limit is one you set yourself. When you reach it, stop and contact support with the `request_id`.

Change the timing as well: wait with backoff between uploads instead of resending at once. Each repeat can store the same files again, and a single version cannot be deleted. Remember that the SDK retries by default, so one call can send the upload up to three times. Setting `max_retries` (`maxRetries` in TypeScript) to `0` on the uploading client gives one request per call.